An internal developer portal at a telecom company has a form for registering identity providers with Anthropic, with separate boxes for each address. When a submission fails, the portal shows a generic red banner, and engineers guess which box was wrong.

The Claude API response already says which one. Workload Identity Federation, which lets workloads exchange an identity provider's JWT for an Anthropic token, validates three URL fields: `issuer_url`, `jwks.discovery_base` and `jwks.url`. A failure returns `400 invalid_request_error`, and the error message has the field name as its prefix:

```text
issuer_url: url must use https scheme
```

The portal can read that prefix and highlight the matching box. For URLs that Anthropic connects to, the checks require `https`, port `443` and a public DNS hostname that resolves to public IP addresses. IP literals are not accepted.